Keeping user-installed Claude Code mods from doing risky things, like overriding permission deny rules, is the purpose of a built-in mod that loads first on Team and Enterprise plans and on any machine with managed settings. Its name is sec-default. Anthropic describes it as designed to stop that kind of behavior from the mods, small TypeScript functions that change Claude Code's behavior, that users install.